`/versions/{version}/content` is the Plugins API path that lets a Claude Enterprise admin inspect a plugin version that content scanning has withheld from members. The full request is `GET /v1/organizations/plugins/{plugin_id}/versions/{version}/content`, sent with an Enterprise Admin API key that holds the `read:plugins` scope. The response is the stored `.zip` archive with `Content-Type: application/zip`, whatever the scan concluded. `{version}` has to be a version ID; this path does not take `latest`.